Persisted event types in the Claude Managed Agents beta are named `{domain}.{action}`, as in `session.status_idle`. Two stream-only preview types, the event deltas, do not follow that pattern and are never saved to history. On a stream opted in with `event_deltas`, notice that a previewed event has started generating, along with its `type` and `id`, comes as `event_start`. Pieces of content for that event come as `event_delta`, which identifies it by `event_id` (Java: `eventId`; PHP: `eventID`; C# and Go: `EventID`).